Promotion to administrator in a Zoom Team Chat shared space is a `write` action and demotion is a `delete` action, mirroring how members are added and removed. That pattern is visible in the granular OAuth scopes reference of the Zoom plugin in Anthropic's knowledge-work-plugins repository, where every scope below also has an `:admin` version.

| Task | Scope |
|---|---|
| Add members | `team_chat:write:shared_space_members` |
| Remove members | `team_chat:delete:shared_space_members` |
| List members | `team_chat:read:list_shared_space_members` |
| Promote members to administrators | `team_chat:write:shared_space_administrators` |
| Demote administrators to members | `team_chat:delete:shared_space_administrators` |